**Ended async call: what to drop and what to keep**

An ended async call on the Claude Messages API is one that began with a `status: "running"` result and has since received its final result. Two rules apply from then on. The call takes no more results, so any output that the work still produces is dropped. The history also has a dependency: as long as `messages` contain a later result of that call, the call itself and its first result must stay in `messages` too.